The intent template for Claude Fable 5 places the purpose of a request ahead of the request itself:

```text
I'm working on [the larger task] for [who it's for]. They need [what the output enables]. With that in mind: [request].
```

Claude Fable 5 tends to perform better with the intent stated, because the context lets it tie the task to relevant information instead of inferring the goal. The benefit applies especially to long-running agents that draw on multiple workstreams.